**Base URL and OpenAPI spec for Zoom Revenue Accelerator?**

Requests to the Zoom Revenue Accelerator API go to the base URL `https://api.zoom.us/v2`. The canonical OpenAPI JSON, the machine-readable description of the endpoints, is published at https://developers.zoom.us/api-hub/iq/methods/endpoints.json. Both values appear in `revenue-accelerator.md`, the reference file in the `rest-api` skill of the partner-built Zoom plugin for Claude. Endpoint paths are appended to the base URL, so listing conversations looks like this:

```
GET https://api.zoom.us/v2/zra/conversations
```

The spec's address contains `iq` even though the non-deprecated conversation endpoints use the `/zra/` prefix. For authentication details, the reference points to a sibling file named `authentication.md`.